# Troubleshooting: Anthropic acted on my Claude content or account after a copyright report

**Symptom.** You use Claude and have received a message from Anthropic saying that action was taken on your content or your account as a result of a copyright report.

**Why you received it.** Copyright owners can send Anthropic notices alleging that a Claude user is infringing their work. Whenever Anthropic acts on one of these reports, it notifies the affected user, provided it can identify them, and sets out its reasons.

**What to look for in the message.**

- The reasons for the action.
- The name of the rightsholder (the copyright owner) and the work identified in the report. Anthropic may share these, so they might or might not be included.
- Instructions for challenging the action.

**What is at stake.** Anthropic's response to infringement notices may extend to restricting or terminating accounts. That measure is aimed at repeat infringers and applies in appropriate circumstances.

**How to respond if you disagree.** There are two possible submissions. One is an appeal. The other is a counter-notification, which is offered only where available. For either one, follow the instructions contained in the communications Anthropic sent you about the action taken.

**If you are unsure which to submit.** Anthropic suggests that a person who is uncertain whether to appeal or to submit a counter-notification may want to consult a lawyer.